**Q: We've been on Claude Enterprise for a while with Standard and Premium seats. Can we keep that mix when we renew? A colleague at another company wants Chat-only seats too.**

Plan on a change. Standard/Premium seats and Chat-only seats are legacy options on Claude Enterprise, and new contracts can't include them. Organizations on either legacy plan type move to the single Enterprise seat at their next renewal, so your Standard and Premium mix ends then. The Enterprise seat includes Claude on web, desktop, and mobile as well as Claude Code.

Your colleague can't get Chat-only seats on a new contract either, with one exception. HIPAA-ready Enterprise organizations keep separate Chat and Chat + Claude Code seat types and aren't eligible for single-seat billing.